Triggering a Claude Code routine from a cloud sandbox with `limited` networking is the case where trust doesn't help: the access token or API key still counts as another organization's. For other calls, the Claude API restrictions in Claude Managed Agents (beta) leave some outside credentials out of the "another organization" category, which normally means any Claude organization other than the one that runs the session. The credentials left out are access tokens and API keys from your trusted organizations.